**Is the Compliance API's Delete project call all-or-nothing? I'd like to know if an error midway rolls things back.**

There is no rollback of deleted sessions. For a claude.ai project in the new projects experience, a delete involving many sessions can take several calls. A 429, or a 503 that carries no error code, can arrive after some of the project's sessions have already been deleted, and those sessions stay deleted.

This affects the order of your work: export anything you must keep before the first call, not after the first error. To finish the job, repeat the call with backoff after a 503, or wait at least `retry-after` seconds after a 429. Don't repeat it if the response has `x-should-retry: false`. The endpoint is limited to Claude Enterprise organizations.